Repeated sign-in prompts can appear for Claude Desktop on 3P users who reach Google Cloud's Agent Platform (formerly Vertex AI) through in-app Google sign-in. They occur when the app's stored refresh token expires under a Google Cloud session length of a few hours or less, enforced by a Google Workspace or Cloud Identity organization. One fix is exempting the OAuth client from reauthentication as a trusted app. Switching to Workforce Identity sign-in, the gateway provider or a service-account key also works. The policy lives in the Google Admin console at **Security > Google Cloud session control**.